`review.sh` is an example shell script that runs a Claude Code security review of a pull request. It pipes the PR diff into non-interactive `claude -p` and adds reviewer instructions with `--append-system-prompt`:

```bash
gh pr diff "$1" | claude -p \
  --append-system-prompt "You are a security engineer. Review for vulnerabilities." \
  --output-format json
```

`"$1"` stands for the first command-line argument, so `bash review.sh 123` fetches the diff for PR 123. Claude Code prints the review as JSON, with the text in the `result` field.